**EFS bucket replacement checklist for platforms**

Swapping the Cloud Storage bucket that stores retained prompts and responses for Enterprise Frontier Safeguards (EFS, beta) on Claude Models on Google Cloud (Google managed) is a four-step sequence:

1. Respond to the bucket's open Safety Cases (possible-misuse reports) and wait until they close.
2. Add a second module block and output to `main.tf`, using new names, then run the Terraform commands again.
3. Set up notifications for the new bucket.
4. Sign in as an admin and save the new bucket.

The old bucket stays working until it expires, as Anthropic needs it for data already stored.